**What a launched MCP server can read**

Suppose you are testing an unfamiliar Model Context Protocol server and wonder whether it can open files that your account can open. If it was started as a process by MCP Inspector v2, the answer is usually yes. The read access of the Inspector generally extends to what it starts, because stdio servers run with your own user identity.